**At startup I got "fullscreen renderer didn't finish starting last time". Have I lost fullscreen mode in Claude Code for good?**

No, this message affects only the current session. The full line, `Claude Code's fullscreen renderer didn't finish starting last time on this machine`, appears after exactly one failed start, meaning that a fullscreen session crashed before it had started successfully. Claude Code runs the session that shows the message in the classic renderer, and it attempts fullscreen rendering (a research preview) again in the next session you start.

A second failed start leads to a different message and a longer-lasting fallback, while a successful fullscreen start resets the count. Versions before v2.1.236 didn't fall back to the classic renderer after a failed start.